Before promising anything to her clients, a freelance copywriter named Hana wants to know which of their websites she could manage by chatting with Claude, and what she has to do to get connected. Some clients built theirs on WordPress.com, and others use the Jetpack plugin.

Both groups are covered by the WordPress plugin for Claude. Its listing in the Claude marketplace states that it works with any site built on WordPress.com or through the Jetpack plugin, so those two routes are what Hana should check for each client's site. Setup goes through one place: the user authenticates through WordPress.com, which sets up the connection, and can then start chatting. From there the plugin lets her build and manage WordPress sites through a conversation.